**When should an MCP server fall back, and when may it refuse a client?**

*Okay, I get the theory that Model Context Protocol extensions are optional, but could someone give me concrete cases? When do I fall back, and when do I turn a client away?*

SEP-2133, the MCP extensions proposal created 2025-01-21, gives one case of each under graceful degradation, its rule for when only one party supports an extension. A server with UI-enhanced tools should keep serving clients that lack the UI extension by returning meaningful text content. A server that requires a specific authentication extension, on the other hand, MAY reject connections from clients that don't support it. What separates the two is whether the extension is mandatory. For changes after finalization, consult the current MCP specification.